A curriculum specialist checking a quiz for alignment needs the standard, the grade and the neighboring standards at a glance. The teacher guide of the `k12-check-for-understanding` skill (Anthropic's `anthropics/k12-teacher-skills` repository) puts these in a meta block of six rows, always in this order:

1. Standard: the CCSS code plus the verbatim standard language from the retrieval.
2. Grade.
3. Rigor: Conceptual, Procedural, Application or Mixed.
4. Learning goal.
5. Prerequisite standards: 1–3 codes, each with a short gist.
6. Leads to: 1–2 codes.

Each row is one label/value span pair, and the contents follow the skill's `references/math.md` file:

```html
<span class="meta-label">Leads to</span>
<span class="meta-value">[1–2 codes]</span>
```

Because the standard's language is verbatim, the specialist reads the retrieved wording itself and not a paraphrase.